**We're thinking of trying Require trusted devices for a month. If we turn it off afterward, does everything go back to how it was?**

Projects that became protected stay that way. While Require trusted devices is on, a private project that someone creates on a trusted device can start out protected, meaning people can use it only on a device they registered as trusted. That protection remains after your organization turns the setting off. It matters for project tags (beta, header `ce-project-tags-2026-10-09`): an Admin API key gets a `404` for a protected project's tags, though the project keeps them. You'll find the setting in claude.ai under Organization settings, on the Capabilities page (claude.ai/admin-settings/capabilities), in the **Remote sessions** part.